Slide decks that Claude made for a cooking school's instructors usually disappear along with their conversations, yet the developer notices a few survivors after a term-end purge. The school uses Claude Enterprise and deletes chats through the Compliance API.

In the unified Claude experience, almost all files that Claude gives a user are deleted with the chat. Two exceptions explain the survivors. A file stays when another chat or project in the organization uses it. Files that Claude gave before October 8, 2026, can also remain, no matter how the chat is deleted.

To catch them next time, the purge should call Get chat messages before deleting and collect each `claude_file_` ID in `generated_files` and in `files` on assistant messages, a list that might be incomplete. Passing an ID to Delete file permanently removes that file, even if another chat or project uses it.